The HTTP status of an error event, an error that the Claude API sends inside a started stream, is either the stream's 200 or missing. It says nothing about the failure. Branches for one status or for one error code's class, such as Python's `anthropic.EnforcedSpendLimitReachedError`, don't catch the event. Code checks `error.type`, which is `e.type` on `anthropic.APIStatusError` in the latest Python SDK.

```python
client = anthropic.Anthropic()

try:
    with client.messages.stream(
        model="claude-opus-5-6",
        max_tokens=1024,
        messages=[{"role": "user", "content": "Tell a short story."}],
    ) as stream:
        for text in stream.text_stream:
            print(text, end="", flush=True)
except anthropic.APIStatusError as e:
    print("\nerror.type:", e.type)
```